**The quiz grader got neither A, B nor C**

A grading script asks Claude for one letter through the Messages API, and its validation rejects what came back. Three situations need different handling. The token limit may have ended the response, possibly before any `text` block existed; increase `max_tokens` and try again. Claude may have declined, in which case another model can be tried. Otherwise, repeat the request or surface the failure. One response field tells these apart: `stop_reason`, which reads `max_tokens` in the first case, `refusal` in the second, and some other value, such as `end_turn`, in the third.